**Questions and Answers: Connector Permissions That Don't Behave as Set (Claude Enterprise)**

*I set a connector to "Blocked" in a custom role, yet a member with that role still uses it. What did I miss?*
Across a member's roles, the most permissive grant wins, so another role probably grants the connector. The conflict warning on the connector row names those roles. Confirm too that the member's role is set to "Custom," because custom role permissions apply to nobody else.

*How do I stop a tool for the whole organization?*
Block it in the organization-wide tool policy. That policy is the ceiling over all role grants, so a tool blocked there is blocked for everyone and needs no block in individual roles.

*A role says "Always allow," but members are still asked for approval.*
See whether the organization-wide policy sets the tool to "Needs approval." The stricter setting applies, and members can't choose "Always allow" until the policy is raised to "Always allow."

*Role and policy both say "Always allow," but "Allow for all tasks" is grayed out in Cowork.*
Cowork has its own organization setting, Allow "Always allow" for connector tools, which gates write-capable connector tools and is off by default. While it is off, the option stays grayed out whatever the roles and policies say, and always-allow preferences saved earlier aren't honored. A read-only tool is exempt only if its connector annotates it as read-only, and most custom connectors don't.

*I just saved a connector change. When will members see it?*
Allow up to 15 minutes for role changes to take effect. Members may need to refresh their browser.